The Shopify plugin for Claude provides seven tools across orders, customers, inventory, discounts and analytics. For orders it has `list-orders` and `get-order`. Customers are covered by `list-customers`. Inventory has two tools, `get-inventory-levels` and `set-inventory`. Discounts use `create-discount`, and analytics uses `run-analytics-query`. All seven names appear in the plugin's Claude marketplace listing and are written with hyphens.